**Q: Checking my polling logic for Claude Managed Agents: a session that completes its task successfully ends up `idle`, not `terminated`. Correct?**

Correct. A session that simply finishes its work goes `idle`. The `terminated` status means either an unrecoverable error or that the session was archived.

There are four statuses in all. `idle` means the session is waiting for input or for a tool confirmation, and sessions created without `initial_events` start there. `running` means the agent is working. `rescheduling` indicates a transient retry. `terminated` covers the two cases above.